**The Connect tokens section of an MCP tunnel's page**

**Connect tokens** is a section on an MCP tunnel's page, which an Owner in Claude Enterprise opens from **Organization settings > Tunnels** in claude.ai. When a tunnel's page lacks this section, the tunnel dates from the research preview. The fix is to follow the procedure called Upgrading from research preview.